"What happens when domain experts can finally build" was a session at Code with Claude. Jason Tangen of the University of Queensland was the speaker, and the talk was scheduled on the Builder stage, one of the event's tracks alongside the Founder stage and the workshops. Its subject was what happens when deep domain knowledge meets AI-native tooling. The agenda placed it in the 10:00 – 10:30 slot.